**Capping the spending of a Python agent session**

Unexpected costs from an agent session can be limited in the Python Claude Agent SDK by giving the session a spending ceiling in USD. A session that goes over that ceiling is terminated automatically. This control arrived in release 0.1.6 under the heading of max budget control, and the option that sets the ceiling is `max_budget_usd`.